**If I send Claude Haiku 5.5 a bare request with no thinking settings at all, who decides whether it reasons before answering?**

The model does. Claude Haiku 5.5 (`claude-haiku-5-5`) has adaptive thinking on by default, so a request that says nothing about thinking still gets it. Adaptive thinking means that Claude Haiku 5.5 determines for itself when to think and how much thinking to do.

This is different from extended thinking, the manual `budget_tokens` mode found on earlier models. You still have influence over the result: the `effort` parameter steers thinking depth, and on the Claude API its default for Claude Haiku 5.5 is `medium`.